A contract analyst at an insurance group can talk to Claude without trouble in the legal team's Slack channels. When she opens a one-to-one conversation with it, though, she gets pointed to setup instructions. She has already connected her Claude account, and doing so changed nothing.

Her account isn't the problem. With Claude Tag on Slack Enterprise Grid, one-to-one direct messages follow each person's home workspace rather than the workspace that was paired with the Claude organization. The legal team's workspace is paired, so its channels behave normally. Her home workspace is a different one in the Grid that the pairing doesn't cover, so her DMs produce the setup redirect, even with a connected account. This is why only some users see the symptom. The fix lies with the admins, who need to pair the whole Grid instead of a single workspace.